**Who may assume an EFS role for removal**

Deleting transcript or review-file versions is tied to a removal source identity, the `sts:SourceIdentity` value under which a role is assumed for that purpose. The Amazon S3 Terraform file for a customer-held bucket in Claude Platform's Enterprise Frontier Safeguards (EFS) restricts who can use it. Any AWS principal (`"*"`) that tries `sts:AssumeRole` on the transcripts or review role with `each.value.removal_identity` is denied unless its `aws:PrincipalArn` appears in `each.value.removal_callers`. The trust-policy statement that enforces this, through `ArnNotEquals`, is `OnlyNamedRolesMayRemove`.